Beatriz, an office manager, uses Cowork in her company's Claude Enterprise organization to update a batch of wiki pages after a move to a new building. Each time Claude is about to change a page, she is asked to confirm. She knows her group was given permission to edit and suspects something is broken.

Nothing is. The wiki is reached through a connector, which gives Claude access to another application, and write access lets Claude change or overwrite information there while acting as her. In Cowork, a member still confirms each connector write unless the setting Allow "Always allow" for connector tools is on. With that setting off, Beatriz should expect a confirmation for every page edit and approve each one as it comes up.